**Q: I assumed the Compliance API's artifact download only gives a preview or a snippet, so I was planning to stitch pieces together. Is that right?**

A: No stitching is needed. `GET /v1/compliance/apps/artifacts/{artifact_version_id}/content`, the Download artifact content endpoint in the Claude API's Compliance API, returns the full text content of the artifact version that you request. What comes back is the complete text, and it belongs to the one version named by the `artifact_version_id` in the path, for example `claude_artifact_version_abc123`. If you want the text of a different version, make another request with that version's ID in the path.